**Where the supplier signal lives**

The Supply Chain page, not the quality register, is home to the supplier signal in the claude-for-manufacturing plugin from Anthropic's claude-plugins-official repository. A register row keeps just a boolean-or-null marker. Before investigation the marker is null, and it can be true only if the supplier-caused flag was raised. The skill `root-cause-capa` writes it, and the quality register record contract names the field `supplier_caused`.